**Q: Claude's first dashboard for our programs is good but not quite there. What's the best way to improve it?**

Treat that first version as a foundation and refine it in rounds. Initial dashboards and presentations from the Claude app establish structure and professional design, and you will notice things to improve once you work with the real files. Ask for specific changes, for example:

- "Tighten the spacing on the trend analysis tab."
- "Add a chart showing donor acquisition cost over time."
- "Include margin notes explaining what each metric means."

Each of these requests names one concrete change, whether to layout, content or explanation. Every round of targeted feedback like this produces a more polished result.